**Q: Two teammates disagree about where Claude cost figures live. One says the usage API, the other says the Enterprise analytics one. Who's right?**

A: Both are. The Usage and Cost Analytics API reports costs alongside token usage, and it serves Claude Console and Claude Enterprise organizations. The Claude Enterprise Analytics API reports cost data alongside engagement and adoption data, for Claude Enterprise organizations.

Choose by what you want next to the cost: tokens point to the first, while user activity and project, skill, or connector usage point to the second. An Analytics API key (`read:analytics` scope, created in claude.ai) works with both. In the Claude Enterprise Analytics API, amounts are decimal strings in cents, so `"41280.000000"` means $412.80 USD.